**Q: What happens mid-task when a long research session on Claude Managed Agents runs out of money? Do I have to start over?**

You don't. A session budget is a platform-enforced dollar cap on one session's list cost. Once the session reaches that cap, it pauses and reports `stop_reason: budget_reached`. Raise the budget and the session resumes.

Expect the pause to come at the cap or a fraction past it, so the final spend may be slightly above the number you set. When you enter the higher amount, remember that it is in cents: going from "500" to "1000" lifts the cap from $5 to $10. Tokens, web searches, and session running time all count toward it.